Catching a launch that needs legal eyes before anyone asks is one of four tasks a Claude marketplace plugin is listed as handling. The other three are checking marketing copy for claims that require substantiation, answering "is this a problem?" questions within minutes, and reviewing product launches against the user's own risk calibration, something the plugin learns in a cold-start interview. That plugin is called Product Legal.